**Q: We have approved access to Claude Mythos models. Doesn't that carry over to the iPhone app we authenticate with App Attest, given that it bills our own workspace?**

It doesn't. An iOS or macOS app that reaches the Claude API through App Attest can't use models that need special access, such as Claude Mythos models, and it can't use relaxed safeguards either. The restriction holds even when your organization has that access through the Cyber Verification Program or a similar program.

The reason is who ends up sending the requests: anyone can install your app. What the app can call is any Claude model that's available to all customers, so pick from those.